**A colleague mentioned I need some kind of "good faith" line in my copyright notice to Anthropic. What does it have to say?**

Your colleague is right. In a written claim to Anthropic that a Claude user is infringing a copyright, you must state that you have a good-faith belief that the disputed use is not authorized. The statement covers three possible sources of authorization: the copyright owner, the owner's agent, and the law. It has to be a statement by you, the person making the claim. It is a separate item from the other required statement, the one made under penalty of perjury about the notice's accuracy and your authority.